No separate API call starts a multi-agent background run in Claude Managed Agents (beta). The agent reads the task in your `user.message` and determines on its own whether a run is warranted. Two places let you influence it: the agent's system prompt, which carries standing guidance, and the `user.message`, where you can request a run for one particular task. The session is created exactly like any other agent's session. The feature behind this is dynamic workflows, controlled by the `workflows` setting of a `multiagent_20261001` block (not available on Amazon Bedrock), and switching it on only makes runs possible.